# Troubleshooting: error classes or codes are missing in the Anthropic TypeScript SDK

**Symptom.** Code written against a recent Anthropic TypeScript SDK refers to an error class, an `APIError` field or an error code that the installed version does not have.

**Likely cause.** Error support was added over several November 2026 releases, and the installed version predates the one you need. Match the missing item to its release below and upgrade to at least that version.

*Fields on `APIError`, or error classes.* `apiMessage`, `errorCode` and `details` were added to `APIError` in 1.5.0 (2026-11-04). That release also introduced client error classes for HTTP statuses and API error codes, error details types, and new error type values.

*Session error types.* Both `tool_use_limit_reached_error` and `compaction_limit_reached_error` came in 1.4.0 (2026-11-02). This was also the release that added generally available (GA) methods for analytics, spend limits and RBAC (role-based access control).

*Ramp limits and External Keys.* Version 1.6.0 (2026-11-05) added an error code for ramp limit errors and error codes for External Key validation failures. Support for signing organization members out everywhere shipped alongside them.

*Billing.* Three additions date from 1.10.0 (2026-11-17): `contract_spend_limit_reached` on messages, `user_profile_billing_not_authorized`, and error codes for linked billing refusals. The `billing_policy` request parameter appeared in that version too, with beta support.

**Quick rule.** Of the four releases, 1.10.0 is the latest, so an app that needs everything listed here should be on 1.10.0 or newer. An app that only needs the `APIError` fields and error classes can start from 1.5.0.